Activity Feed events in the Compliance API carry changes from the claude.ai Security posture page (the comparison of Claude settings with Anthropic's recommended controls) into a security information and event management (SIEM) system. An organization that already ingests the whole feed has these events. They support three uses: alerting on risky changes, normalization to the Open Cybersecurity Schema Framework (OCSF), and finding who accepted which risk, when, and until when.